Samir writes quarterly summaries for a nonprofit and needs a report with a title, body text and a second page with its own heading.

For documents of several pages, the `pdf` skill in the research-agent demo of anthropics/claude-agent-sdk-demos uses Platypus, imported from `reportlab.platypus`. A `SimpleDocTemplate` names the file and page size. `getSampleStyleSheet()` supplies styles such as `'Title'`, `'Normal'` and `'Heading1'`. Content goes into a list called `story` as `Paragraph`, `Spacer` and `PageBreak` elements, and `doc.build(story)` produces the PDF.

```python
from reportlab.lib.pagesizes import letter
from reportlab.platypus import SimpleDocTemplate, Paragraph, Spacer, PageBreak
from reportlab.lib.styles import getSampleStyleSheet

doc = SimpleDocTemplate("report.pdf", pagesize=letter)
styles = getSampleStyleSheet()
story = []

story.append(Paragraph("Report Title", styles['Title']))
story.append(Spacer(1, 12))
story.append(Paragraph("This is the body of the report. " * 20, styles['Normal']))
story.append(PageBreak())
story.append(Paragraph("Page 2", styles['Heading1']))
story.append(Paragraph("Content for page 2", styles['Normal']))

doc.build(story)
```